**`BetaManagedAgentsDeletedMemory`**

`BetaManagedAgentsDeletedMemory` is the object returned by Delete a Memory, a beta endpoint of the Claude API on Amazon Bedrock that removes a memory from a memory store. The object serves as confirmation of the deletion. In the example response with status 200, it contains `id`, `memory_id` and a `type` of `memory_deleted`, with placeholder values in the two ID fields:

```json
{
  "id": "id",
  "memory_id": "memory_id",
  "type": "memory_deleted"
}
```